**My `INVALID_JSON` error message comes out malformed whenever Claude's broken tool input contains quotation marks. I build it as `'{"INVALID_JSON": "' + raw_input + '"}'`. What's wrong?**

String concatenation does not escape anything, so quotes and other special characters in the raw input break the wrapper. Build it with a JSON library, which escapes them correctly. In Python:

```python
import json

raw_input = '{"city": "Par'
content = json.dumps({"INVALID_JSON": raw_input})
```

The resulting string goes into the `content` of a `tool_result` block with `is_error` set to `true`. This wrapper is how an application reports unparseable input from fine-grained tool streaming back to Claude on the Messages API. It is not used for a strict tool call whose block stays open, which you leave out of the next request.